**Getting an absolute score for each case**

A win rate says how often one version of a Claude app beats another, but a brand-new email-drafting feature may have no baseline, and a team may want a standalone number for every case anyway. When the output is open-ended, with no one correct answer yet clear criteria for quality, another Claude call can read the input, the one output and the rubric, then return a score and a brief explanation. This grader is the model-graded pointwise rubric.